**The `status` field in batch processing (Claude API)**

The `status` field of a `tool_result` block, which on the Messages API takes `running`, `completed` or `failed`, isn't allowed in batch processing. The restriction covers the field itself, so all three values are excluded. Because `status: "running"` is what makes a tool call async, a batch request can't answer a call with a running result. A result in a batch omits the field:

```json
{ "type": "tool_result", "tool_use_id": "toolu_01", "content": "All tests passed." }
```